A photo printing service started its agent with two operations, named `query` and `get`. The agent now reaches a database and a file store, and more services are coming. The names no longer reveal which system each operation touches.

Claude Managed Agents (beta) calls these user-defined operations custom tools, and the advice for this stage is meaningful namespacing. When tools span multiple services or resources, begin each name with the resource it works on. The database operation becomes `db_query`, and the file store operation becomes `storage_read`.

A resource prefix keeps tool selection unambiguous as the library grows, because the name itself says where the call goes. The developer changes each tool's `name` in the agent's `tools` list. Two prefixes are unavailable for new names: `mcp__` and `ant__` both cause a 400 error.